The translation kickoff prompt in the Claude Code Migration Kit, `prompts/04-translation-kickoff.md`, describes itself as deliberately short. The kit's reasoning is that by Step 3, the translation step, "the rulebook is the prompt": RULEBOOK.md, which every agent reads, carries the migration's rules. The kit turns this into a test of readiness, stating that "if your kickoff needs to be longer than this, your rulebook isn't done."